**Which standard describes tool arguments to Claude?**

Describing a tool function's arguments to Claude on Amazon Bedrock does not call for a format created specially for AI. Developers write the argument description in a data validation standard that has existed for years and serves purposes beyond AI tools. Anyone who has used it to validate data is already acquainted with it. The standard is JSON Schema.